**Conflict and size statuses: `409` and `413`**

`409` marks a conflict in the Claude Enterprise Plugins API and occurs in three situations: a name is already taken, a version's `content_scan` reads `processing`, or a conflicting upload is in progress. `413` marks a request body over the size limit. That limit is 200 MB for an upload and 32 MB for marketplace validation, the check of marketplace content before it is connected.